A bakery's kitchen helper has a small Python function that converts oven temperatures. Its author wants Claude to be able to call it, and has a half-finished dictionary open that repeats the function's name, argument and purpose by hand.

Letting Claude call your code is tool use, also known as function calling, and that dictionary is an attempt at the tool's schema. The Anthropic Python SDK's tool helpers make it unnecessary: a tool is written as a pure Python function, and the `@beta_tool` decorator, imported from the `anthropic` package, generates the schema from the function signature and the docstring.

```python
from anthropic import beta_tool


@beta_tool
def to_celsius(fahrenheit: str) -> str:
    """Convert an oven temperature from Fahrenheit to Celsius.

    Args:
        fahrenheit: The temperature in Fahrenheit, for example, 350
    Returns:
        The temperature in Celsius.
    """
    return str(round((float(fahrenheit) - 32) * 5 / 9))
```

The decorated function can then go in the `tools` list of `client.beta.messages.tool_runner`.